The maintainer of a ticketing back end for a theater inherits Python code on Claude Sonnet 4.6 with a token budget for reasoning. She wants reasoning between lookups, and a log that separates thoughts, calls and answers.

With manual extended thinking, the Anthropic Python SDK requests interleaved thinking through `client.beta.messages.create` and the `betas` argument. Each returned block is then handled by its `type`.

```python
response = client.beta.messages.create(
    model="claude-sonnet-4-6",
    max_tokens=16000,
    thinking={"type": "enabled", "budget_tokens": 10000},
    tools=[seating_tool, pricing_tool],
    messages=[{"role": "user", "content": "Price four adjacent balcony seats."}],
    betas=["interleaved-thinking-2025-05-14"],
)

for block in response.content:
    match block.type:
        case "thinking":
            print(block.thinking)
        case "tool_use":
            print(block.name, block.input)
        case "text":
            print(block.text)
```

The two tools are her own definitions, and `client` is `anthropic.Anthropic()`. This header is deprecated on Claude Sonnet 4.6; adaptive thinking on that model interleaves without it.